# Audit checklist: parent settings that survive all five Claude Code locks

With `parentSettingsBehavior: "merge"` deployed, an application that launches Claude Code can pass it parent settings. Setting the five `allowManaged*Only` locks narrows what those settings can do, but the keys below still pass the filter. Check each against your fleet's managed settings.

**`forceLoginOrgUUID`.** A parent's value is honored if the managed settings that Claude Code applies have no org UUID. When they do have one, it blocks the parent's value and is the UUID that gets enforced. Sign-in through a Claude apps gateway doesn't check this key.

**`allowedMcpServers`.** A parent's list is honored whenever no admin list is in force. Turning on `allowManagedMcpServersOnly` doesn't change that, since the lock simply enforces the list that wins as the managed value. Define the list next to the lock in your highest-priority admin source. Behavior differed before v2.1.223, when either key in any admin source was enough to block the parent's list.

**`availableModels`, `allowedProviders`, `strictKnownMarketplaces`.** These are the model list, the API provider allowlist, and the plugin marketplace allowlist. For each one, the parent's value is honored when the winning managed source leaves that key unset. If you restrict models, providers, or marketplaces, set the matching key in the winning managed source. The provider behavior requires Claude Code v2.1.285 or later, and the marketplace behavior requires v2.1.282 or later.

**`strictPluginOnlyCustomization`.** No lock stops this key. When a parent passes it, Claude Code disregards the developer's own customization, protective hooks included.